**Worked example: a quarterly payment in the tax-season-organizer skill**

The tax-season-organizer skill in Anthropic's Small Business plugin lays out a quarterly estimated tax summary for review by the owner's accountant. This example follows its calculation with hypothetical figures. The plugin does not provide tax advice.

**YTD snapshot.** The summary shows year-to-date (YTD) net profit with its date range. Suppose that is USD 40,000 for January 1 to June 30, annualized to an estimated USD 80,000 for the year. The business type, here sole proprietor, is flagged as assumed, not confirmed.

**Self-employment (SE) tax.** The skill works from the annualized profit, not the YTD figure:

- 80,000 × 92.35% = 73,880.00
- 73,880.00 × 15.3% = 11,303.64
- The deductible SE half is 5,651.82.

**Federal income tax estimate.** This part shows adjusted net income, the assumed bracket and the resulting estimate. The bracket defaults to 22%, with a note to confirm it with the accountant. Suppose the federal estimate is USD 16,000.

**Total estimated annual liability.** SE tax plus federal income tax gives 11,303.64 + 16,000 = 27,303.64.

**Quarterly payment.** The skill subtracts payments already made from total liability and divides by the quarters still ahead. If the owner has paid USD 13,000 and two quarters remain, the result is (27,303.64 − 13,000) ÷ 2 = 7,151.82. The summary shows that dollar amount and its due date. Had the owner missed a quarter, that quarter would get its own catch-up line, separate from the next payment.